A fresh agent session has no memory of what the previous one did, so something must pass the state along. One approach has the agent itself keep progress notes and make git commits, following a convention set in `CLAUDE.md`, while the hook `hooks/commit-on-stop.sh` serves as a backstop for anything still uncommitted at session end. On the Agent SDK, a system prompt and a `Stop` callback fill those two roles. In anthropics/cwc-long-running-agents this pattern is named the agent-maintained handoff.